**Ending access to items shared by someone who left**

Items shared by a departed member of a Claude Team or Enterprise organization keep working for recipients until the sharing is ended. An Owner can end it for a single item or for everything that person shared in one step, and recipients lose access immediately after confirmation. The path begins in Organization settings, on the Inventory tab of Plugins & skills or the Plugins page: select Review in the notice, choose the former member, then use Stop sharing.